For a code-quality report, Dmitri has an agent tally empty error-handling blocks that stretch over several lines. His column heading reads "matching lines," yet the figures don't agree with the lines he counts by hand.

The unit being counted depends on how the search ran. In the TypeScript Agent SDK, the `Grep` tool's `count` mode normally gives the number of matching lines per file. It counts matches instead when two conditions hold together: the `multiline` input is `true`, and the pattern can match a line break.

Dmitri's pattern spans line breaks and runs with `multiline` set to `true`, so his numbers are matches, and the heading should say so. A search in `count` mode that meets only one of the conditions, or neither, still reports matching lines per file.